**Does moving to a cloud provider remove the 30-day rule?**

It doesn't; a move changes only where the data is held. Retained data remains inside the cloud provider's environment on Google Cloud's Agent Platform and on Amazon Bedrock, and those platforms document how to enable retention. Claude Platform on AWS is grouped with the Claude API, where Anthropic handles what is retained. The rule is the 30-day retention requirement, which applies wherever Claude Opus 5.6 and Claude Fable and Claude Mythos 5.2, 5.1 and 5, the Covered Models, are offered, unless the organization qualifies for zero data retention.